# Decision Guide: Built-in Browser or Claude in Chrome for Cowork?

Team and Enterprise organizations decide how Claude reaches the web in Claude Cowork. The candidates are the browser built into the Claude Desktop app and the user's own Chrome browser, through the Claude in Chrome extension. An organization may turn on either of them, both of them, or none.

**Pick Claude in Chrome when work starts from a signed-in page.** The extension lets Claude act in the user's Chrome browser, on the page that is already open, using the accounts the person is already signed in to. Plan for distribution, because each user's browser needs the extension deployed or installed.

**Pick the built-in browser when Claude should work apart from users' own browsers.** It is separate from them, so Claude doesn't see a user's logins unless that user chooses to import them.

**Enable both when people work differently.** Each user then selects the browser Claude uses for web tasks with the **Preferred browser** toggle in Settings > Cowork. The starting preference depends on the user's situation:

| User | Browser they start with |
|---|---|
| Already uses Claude in Chrome | Claude in Chrome stays preferred |
| Doesn't have the extension | Built-in browser |

**Enable neither** if Claude should not use a browser in Cowork.

As an example, an analyst who spends the day in a signed-in web dashboard can set Claude in Chrome as preferred, while a colleague in the same organization who never installed the extension gets the built-in browser.